`computer_toolset_20260801` is a client toolset: Anthropic defines the tools, and the developer's application runs every call. For each `tool_use` block in a Messages API response, the application takes the block's `input` and performs that action on its own container or virtual machine. It then packages the outcomes as `tool_result` blocks and sends another Messages API request. Claude has no direct connection to that environment.